Leaders who set out to build a culture of AI fluency are dealing with one system that has three parts. It combines the mindsets their people hold, the AI-related skills those people can use when tasks are complex, and the access they have. Claude Academy calls these parts the levers of organizational transformation with AI and explains them in "Building AI-fluent organizations".